# Trade-off review: request choices that narrow server-side fallback

Server-side fallback retries a refused request on another Claude model. It is in beta on the Claude API and on Claude Models on Google Cloud (Anthropic managed), under the header `server-side-fallback-2026-07-01`. Three choices in a request affect whether a fallback takes place.

## `"default"` or a named list

The `fallbacks` field holds either the string `"default"` or a list of entries. Any other string gets the 400 `fallbacks: Input should be a valid array`.

```json
{ "fallbacks": "default" }
```

This form is short, but the refusal's category might have no recommended model that the caller can access, and then the refusal stands. Listing models by name is worth a try in that situation, provided the requested model has permitted fallback models.

## Message thread or full conversation

For a request on a message thread, the API might skip a fallback model. A team that needs the skipped model sends the whole conversation without a thread.

## Schema or no schema

Structured outputs and strict tool use attach a schema to the request. Some of these cases get no fallback, so an application that relies on schemas should expect that a refusal may be returned as is.

## What no choice changes

Certain refusal categories are excluded, and server-side fallback never retries them. Replacing `"default"` with a list or dropping the thread does not alter that, so check the category before reworking the request.